The `quickdesign` skill tells Claude not to re-describe in words a person, wardrobe or product that a reference image already shows. For `nano-banana-2` and Seedance 2.0 R2V, it says, such prose competes with the visual anchor and causes drift. Labels like `@Image1` should do the work, and the prompt should describe only what is new, as in the skill's example:

```
Edit @Image1: change pose to iPhone mirror selfie. Add a white ribbed
tank top + oversized baggy jeans. Sneakers matching @Image2 visible at
the bottom of the frame. Keep face, hair, makeup, jewelry, and
lighting unchanged from @Image1.
```